A member on a Standard seat of a seat-based Claude Enterprise plan has no monthly allowance to claim for Claude Agent SDK usage. A colleague on a Premium seat of that same kind of plan can claim $200, and a user on a usage-based Enterprise plan can claim $20. These eligibility rules and amounts belong to the Agent SDK monthly credit, which Enterprise plans offer from June 15, 2026.